Posting from AI to Tumblr, Pixelfed (limited), Slack (limited) or DEV (unofficial) is possible through connections offered by a plugin in the Claude marketplace, according to that plugin's listing. Of these four services, Tumblr is the only one listed without a qualifier. The plugin is A1 Lane, a tool for drafting, scheduling and publishing social posts and videos.